To keep a flagged Claude Managed Agents agent from running while its risk detection fix goes in, an administrator stops it first and restarts it afterward. The fix and the updates to existing sessions happen in between. Stopping takes a click on **Pause agent**, located on the agent's findings page, plus a confirmation. Restarting takes a click on **Resume**, which is confirmed with **Resume agent**.